**If we delete an RBAC Group, do its Claude Code managed settings keep applying to anyone? I can still see it in the ordering.**

They apply to nobody. In the Claude Code Managed Settings API (beta, Claude Enterprise organizations only), the settings of a deleted RBAC Group remain in `rbac_group_order`, but they match no member.

That is why the group stays visible. `GET /v1/organizations/claude_code/managed_settings/rbac_groups`, which lists groups from highest precedence down, includes deleted groups that still have settings and marks each one with an `rbac_group_status` of `{"type": "deleted"}`. Seeing such an entry in the order does not mean that any member of your organization matches those settings.